# An old leak scare that affects today's upgrade

Months ago, the team behind an invoice-processing tool suspected that a secret had been exposed, so they swapped the encryption key of their self-hosted Claude Managed Agents deployment for a new one. Now they are upgrading to 0.20.0 and consider that incident closed.

The upgrade procedure has an extra step for this history. If the deployment's encryption key was ever rotated because it might have leaked, the signing key should be replaced as well. The step applies on both Kubernetes and Docker Compose.

Its place in the maintenance window is specific:

1. Stop running work.
2. Back up the database and confirm that the backup finished with no error.
3. Replace the signing key.
4. Start the new release.

The trigger is rotation of the deployment's encryption key after a possible leak. That key is different from the `age` backup key, which encrypts the database dump.